**Finding and adding platform clients in the Anthropic Python SDK**

A contributor looking for a platform client's implementation in `anthropics/anthropic-sdk-python` won't find it in the same-named module under `lib/`, since those modules do nothing but re-export. Adding a client means creating a separate package with two pieces: a `_client.py`, and an `__init__.py` whose exports are limited to the client classes. As the repository's CLAUDE.md describes it, the generator puts the tests in `tests/cloud_clients/` and the clients themselves in `src/anthropic/_cloud_clients/`.